Raindrop's MCP server, listed in the Claude marketplace, supports direct queries from a coding assistant. Five kinds of Raindrop data can be queried this way: events, signals, issues, conversations, and memory. Direct querying is one of two routes Raindrop describes, the other being to hand the investigation to Raindrop Triage.